**A long report stops partway through**

Tomasz maintains a Ruby service that drafts long market reports with Claude. Some responses stop at a limit before the report is finished, so he wrote code that sends the partial text back and glues the pieces together.

Resumption is the feature built for this problem. The Anthropic Ruby SDK added support for resumption and server timeouts in version 2.25.0 (2026-12-22). To continue a response that stopped at a limit, Tomasz does two things: he sends the `resumption-2026-10-08` beta, and he enables `resumption`. A second setting, `server_timeout_minutes`, sets how long the server works on a request.

Upgrading affects refusal handling too. In the beta types of 2.25.0, `stop_details` became a union, so his code has to check its type before reading a refusal's fields.